Stripping thinking on a model switch is a known cause of preserved-thinking breaks on the Claude API and should never be done. The culprit is code that filters thinking blocks out of the history when the route changes, for example a filter on `type == "thinking"`. The filter is also unnecessary. As of 2026-09-03, the API dropped a block that the current model could not read and did not reject the request over it.